A pull request for a Claude-powered code review bot has sat unmerged for a week. Its description reads "reworded the system prompt", and nobody on the team feels confident approving it.

The edits came from an eval hill-climb, the `/claude-api hillclimb` loop in which a fixed eval is run, failures are read, the codebase is changed and the eval is run again. The final report of that loop is what lets people trust the diff enough to merge it, so it has to be specific about why each change helps. Naming the edit without the reason falls short of that. The developer rewrites each entry to connect the change to the behavior it fixes, for instance explaining that an added instruction stopped the bot from commenting on untouched files. The report goes in the PR description, or in a markdown file when no PR is wanted.